**Q: I already define my RBAC group in Terraform with the Anthropic provider. I assume I can reference that group's `id` when adding a member instead of pasting the ID by hand. Is that correct?**

That's correct, and it is how the documented example for `anthropic_beta_rbac_group_member` in the Anthropic Terraform provider (public beta) is written. The example sets `rbac_group_id` from the `id` of an `anthropic_beta_rbac_group` resource, and it sets `user_id` to a literal string beginning with `user_`:

```terraform
resource "anthropic_beta_rbac_group_member" "example_beta_rbac_group_member" {
  rbac_group_id = anthropic_beta_rbac_group.example_beta_rbac_group.id
  user_id       = "user_01WxYzAbCdEfGhJkMnPqRsTu"
}
```

Here `example_beta_rbac_group` is the name given to the group resource, so use your own group resource's name in its place. The `user_id` value is a sample, and you replace it with the ID of the User you are adding.